A podcast show-notes service still runs its archive jobs on a Claude model older than 4.5. Its code has a branch for outputs that get cut off when the model runs out of room for input and output together, and on that older model the branch never triggers.

The branch checks for `model_context_window_exceeded`, the Claude Messages API stop reason returned when Claude reaches the model's context window limit. Whether the API can return it depends on the model version. Claude 4.5 and later models need no extra setup. For models earlier than Claude 4.5, the value must be enabled by adding the beta header `model-context-window-exceeded-2025-08-26` to the request.

The service adds that header to its archive jobs, or moves them to a Claude 4.5 or later model. Either way, a response with this stop reason is valid and should be treated as truncated.